Zero data retention is an example of a restricted compliance configuration, and under one the beta Claude Tag API (Claude Enterprise organizations only) treats Terraform requests as follows:

- Setting up a channel is refused.
- Attaching a Bundle is refused.
- Changing a setting is refused.
- Removing a channel succeeds, even while Claude is on in it.

Because removal works with Claude still on, and because a settings change would be refused, leave `enabled` as it is before you remove the channel.